**Q: I noticed Claude Desktop on 3P requesting a model catalog from `downloads.claude.ai`. What's that for, and what breaks if I turn it off?**

The app is fetching Anthropic's signed model catalog, which supplies names, descriptions and effort options for the model picker. In Claude Desktop on 3P (third-party), the boolean key `modelCatalogEnabled` ("Model catalog metadata", since version 2.110.0) controls this and is on unless set to `false`. It is not available in the Admin Console. If `modelCatalogUrl` is set, the app fetches from that address instead.

```json
{"modelCatalogEnabled": false}
```

With it off, the app makes no catalog request and uses only its bundled copy. A newer model may then show no effort options until the app is updated.